**Q: I've built presentations for years, and my routine is content first, branding cleanup last. If I use Claude in PowerPoint, at what point does the branding come in?**

It comes in at the beginning. Claude for PowerPoint (also called Claude in PowerPoint) helps keep a presentation on-brand from the start of building the deck. When you describe what you need, the slides that Claude generates match your brand guidelines, so branding is part of the generation step. That differs from your current routine, where the brand is applied after the content is written. The whole process runs inside the PowerPoint app, from creating the new deck from a prompt to editing slide content.